**Attributing Claude Code cost to subagent types**

To see which kinds of subagent drive spending in Claude Code, group the OpenTelemetry metric `claude_code.cost.usage` by subagent type. Agents that are built in, or that come from an official-marketplace plugin, show their actual names. Any other agent a user defined shows as `"custom"`, and setting `OTEL_LOG_TOOL_DETAILS=1` reveals its real name. Requests that no named subagent type sent carry no value. The attribute for this grouping is `agent.name`.